**The `list` call on `client.beta.sessions.events`**

In the Python SDK, `list` on `client.beta.sessions.events` takes a session ID and returns the full event history of that Claude Managed Agents session. Managed Agents is in beta. The events are held in the `data` attribute of the result. Each one carries fields such as `type`, the event's name in `{domain}.{action}` form, and `processed_at`. In this example, `client` is the SDK client and `session` is an existing session.

```python
events = client.beta.sessions.events.list(session.id)
for event in events.data:
    print(f"[{event.type}] {event.processed_at}")
```